# Worked Example: Drafting a Sync Runbook with `/runbook`

Suppose an operations team wants a runbook, a repeatable written procedure, for a sync script. The `/runbook` skill in Anthropic's Operations plugin supplies a Markdown template, and this example walks through the header, the two checklists and one step.

**Header and Purpose.** The document begins with these lines:

```markdown
## Runbook: [Task Name]
**Owner:** [Team/Person] | **Frequency:** [Daily/Weekly/Monthly/As Needed]
**Last Updated:** [Date] | **Last Run:** [Date]
```

The team names the task, assigns a team or person as Owner, picks one of the four frequencies and enters both dates. The Purpose section beneath explains what the runbook accomplishes and when to use it.

**Prerequisites.** This section is a checklist of three kinds of need: access or permissions, tools or systems, and data or inputs. For the sync task, access to the ops server would be one entry.

**A Procedure step.** A first draft might say "Run the script." The skill rejects that wording, since its first tip is to be "painfully specific." The version that it gives as a real step is "Run `python sync.py --prod --dry-run` from the ops server." The step also needs a number and a name, an "Expected result" line saying what should happen, and an "If it fails" line saying what to do.

**Verification.** After the Procedure comes a second checklist. Here the team lists how to confirm that the task completed successfully and what to check.